Before assigning a code review, a lead agent in a Claude Managed Agents (beta) multiagent session can look at which agents are on its roster. It can then pass the task to the reviewer and later message that reviewer again, since subagent threads persist and keep their earlier turns. The lead, or coordinator, does this with two tools that the platform supplies to its thread. Viewing the roster is `list_agents`, and tasking or messaging a member is `send_to_agent`.